`rbac_group_name` on a Get Connector Usage row (`GET /v1/organizations/analytics/connectors`, Claude Enterprise plan) is the resolved display name of an RBAC group. It accompanies `rbac_group_id`, the tagged `rbac_group_...` identifier, when name resolution is available. The name is null if the group has been deleted or if it could not be resolved. In every case `rbac_group_id` remains the stable key.